Phoenix by HG Insights is a plugin listed in the Claude marketplace on claude.com. Its listing describes it in one line as "AI-powered B2B data intelligence & analytics." B2B stands for business-to-business, and the data it brings into Claude concerns companies: the technologies they use, their spending patterns and their profiles. The listing page carries an "Add to Claude" option.